**Q: My MCP server verifies the signature on each bearer token and then forwards the same token to the upstream API. I think that's enough. Am I missing anything?**

Two things, according to the auth reference in Anthropic's `build-mcp-server` skill. First, a valid signature isn't sufficient. The MCP spec requires, as a MUST, audience validation per RFC 8707, which means checking that the token was minted for your server. A token issued for `api.other-service.com` must be rejected even if its signature checks out.

Second, accepting a token and forwarding it upstream is called token passthrough, and it is explicitly forbidden. When your server needs to call another service, it has to exchange the token or use its own credentials.